An insurance company's platform team routes model traffic through a model gateway that another department owns. A developer turns on web access for the claims-research agents on their self-hosted Claude Managed Agents server, and suddenly every turn fails, even turns that have nothing to do with the web.

The gateway is the place to look. With web tools on, it must forward both the `web_search` and `web_fetch` tool definitions unchanged to a provider that runs them. If the gateway rejects those definitions, every turn fails for agents with the default toolset, which matches this symptom. The check belongs before setting `web_tools.enabled: true` in the settings file: ask the gateway's owner to confirm that both definitions pass through unmodified and that the provider behind the gateway runs the tools.